**I found SEP-1686 while searching for long-running MCP tool calls. Is that the spec I should implement?**

Treat it as history. SEP-1686 ("Tasks") is a Standards Track proposal for the Model Context Protocol (MCP), created 2025-10-20. It introduced the task primitive and the task ID, which let a client send a request such as a tool call now and fetch its state and result later. The proposal is kept as a record of the experimental tasks feature that shipped in the `2025-11-25` specification, and later protocol changes are not reflected in it. The draft specification takes tasks out of the core protocol and places them in the `io.modelcontextprotocol/tasks` extension, defined by SEP-2663. For binding requirements, follow the current MCP specification and its changelog.